Hiroshi is designing a shared sketching feature for an architecture studio's video review tool, built on the Zoom Video SDK for Web. He plans to send pen movements between participants and wonders how much traffic he can push.

The path he has in mind is the command channel, which carries custom data between participants. The Zoom plugin's Web command channel example, in Anthropic's knowledge-work-plugins repository, lists four limits:

- The maximum message rate is 60 messages per second.
- The recommended maximum message size is about 1KB.
- Reliability is best effort, and delivery is not guaranteed.
- Scope is the same session only.

For Hiroshi, this means staying at or under 60 sends per second and keeping each message near or below 1KB. His design also cannot assume that every message arrives, and nothing he sends will reach reviewers in a different session.